Key-only tooling still has a route to the sensitive Claude Admin API requests that a Console Admin API key can never send, namely a workspace's External Storage or human review, OpenTelemetry destination changes, and `data_controls`. An access token is the preferred credential, so reach for it whenever the tool can send one. Otherwise two conditions must hold: **Allow API keys to perform sensitive actions** is on in the Claude Console, which also exposes those actions to a leaked key, and the tool uses an organization-scoped personal key or service account key.